Moving the Claude Cookbook scheduled repository reviewer from its three-file sample to a real codebase raises the question of which limits to trust. The notebook's cells carry turn and spending limits sized for that small sample alone, whereas the defaults in the Python script `scheduled_review.py` already allow room for a real repository. To adjust them, open the top of that script, where the Claude Agent SDK bounds `max_turns` (the cap on the agent loop) and `max_budget_usd` (the cap on spend) are kept.